A bicycle parts shop runs a Go back office. Its developer wants one request setup that does two jobs: let executed code call the shop's order lookup, and show Claude a sample order id.

On the Claude API this combines programmatic tool calling (`AllowedCallers`, a `[]string`) with tool input examples (`InputExamples`, a `[]map[string]any`). Both are non-beta fields on `anthropic.ToolParam` in the Anthropic Go SDK. The code execution tool is declared beside the custom tool:

```go
Tools: []anthropic.ToolUnionParam{
    {OfCodeExecutionTool20260120: &anthropic.CodeExecutionTool20260120Param{}},
    {OfTool: &anthropic.ToolParam{
        Name:           "lookup_order",
        Description:    anthropic.String("Look up an order by id. Returns it as JSON."),
        InputSchema:    anthropic.ToolInputSchemaParam{Properties: map[string]any{"order_id": map[string]any{"type": "string"}}, Required: []string{"order_id"}},
        AllowedCallers: []string{"code_execution_20260120"},
        InputExamples:  []map[string]any{{"order_id": "A-1001"}},
    }},
},
```

The schema makes `order_id` a required string, and the example supplies `A-1001` under that same key. A pending call to `lookup_order` returns as a `ToolUseBlock`.